**Seven values for an advisor failure**

A failed call to the `advisor` server tool is described by a single code in Claude's beta Messages API (`POST /v1/messages`). The permitted values are `model_not_found`, `overloaded`, `prompt_too_long`, `max_uses_exceeded`, `unavailable`, `too_many_requests` and `execution_time_exceeded`. One of these seven strings goes in the `error_code` field of an object placed in the `content` of an `advisor_tool_result` block. That object's `type` is `advisor_tool_result_error`.